Client variables can leak into the server of a self-hosted Claude Managed Agents deployment on Docker Compose if one shell is used for both jobs. The restore procedure avoids this by splitting the work. A second terminal is set up to point the client at the server, and it is used for redoing changes made after the backup and for managing environment keys. The one command to keep out of that second terminal is `docker compose`, since it would hand those variables to the server.